Counting affected requests from the Activity Feed won't work for a period when the Inference hooks circuit breaker was tripped in a Claude Enterprise organization. Per-request Inference hooks activities are suspended during that window, in which the AI security server is not contacted, and an automatic reset leaves no entry regardless of mode. What the feed does contain, with the Compliance API enabled, is one record per trip rather than per request: the `inference_hooks_circuit_breaker_tripped` activity.